**Q: How can I check on one of our OpenTelemetry export targets through the Claude API?**

We set up a destination for our spans a while ago and I have its ID. I'd like to look at it without changing anything.

**A:** Call the Retrieve a Telemetry Destination endpoint of the Claude API:

`GET /v1/organizations/telemetry_destinations/{destination_id}`

A telemetry destination is the OTLP/HTTP endpoint that your organization's spans are exported to, together with its settings. This GET request reads a single destination and reports three things about it: how it is configured, what state it is in, and the results of its most recent deliveries. Put your destination's ID in place of `{destination_id}` in the path.